**Q: First project with Claude here: a tutoring bot whose sessions last for hours. Must I write my own code to summarize old messages so the chat doesn't hit the limit?**

On supported models, the Claude API can do that for you through server-side compaction. The context window is all the text the model can reference while responding, and each turn adds to it. Compaction automatically summarizes the earlier parts of the conversation on the server, which lets the session continue past the context window limit.

It is the primary context management strategy for long-running conversations and agentic workflows. Note that compaction is a beta feature, available for Claude 4.6 and later models and for Claude Mythos Preview, so check that your bot uses one of those.